As a safety net, a developer at an auction house lists both the old and new desktop-control definitions in one `tools` array, expecting the model to pick whichever works while cataloging lots in a desktop program.

Computer use, Claude's client-side tool for operating a desktop, does not allow that: its two forms can't share a request. The earlier form keeps working on the models and platforms that offer it, needs beta `computer-use-2025-11-24`, and looks like this:

```json
{"type": "computer_20251124", "name": "computer", "display_width_px": 1280, "display_height_px": 800}
```

The current form, the computer toolset, needs no beta header:

```json
{"type": "computer_toolset_20260801"}
```

His code has to choose one form per request. Claude Opus 5 accepts either, whereas Claude Opus 5.6 and Claude Sonnet 5.6 return a 400 for the earlier tools.